Staff at an outpatient clinic keep copying text between their Microsoft work tools and a Claude chat window, and they ask the IT administrator for a direct integration. The clinic runs Claude Enterprise with Anthropic's Business Associate Agreement (BAA) accepted, and the administrator wants to know what he takes on by saying yes.

The product in question is Claude for Microsoft 365. It is available to use in Claude Enterprise, but some of its features are in beta and are not covered under Anthropic's BAA. The clinic's agreement therefore can't be assumed to reach everything that staff do in it. An administrator who enables Claude for Microsoft 365 is responsible for ensuring that the workforce uses it in compliance with applicable legal obligations.